**Q: Fast mode tokens only, from Claude's usage analytics. Is that under service tiers?**

No, inference mode has its own filter. On the Claude API's beta endpoint `GET /v1/organizations/analytics/usage`, the `speeds[]` query parameter selects the inference mode and accepts `fast` or `standard`. The `service_tiers[]` filter has no `fast` value. This request returns only usage in fast mode:

```
GET /v1/organizations/analytics/usage?starting_at=2026-03-01T00:00:00Z&speeds[]=fast
```

To compare the two modes side by side, use `group_by[]=speed`, which breaks out per-mode values:

```
GET /v1/organizations/analytics/usage?starting_at=2026-03-01T00:00:00Z&group_by[]=speed
```

Both calls need an API key with the `read:analytics` scope or an Admin API key. The endpoint is not available to organizations with HIPAA readiness enabled, whose requests return a 400 error.